Developers who want code intelligence and diagnostics for an Elixir project inside Claude Code can get them by connecting Claude Code to a language server, a background program that analyzes code. For Elixir, the Claude marketplace offers a plugin that makes this connection to the ElixirLS language server. The plugin is named Elixir LS, and its marketplace identifier is `elixir-ls-lsp`.